**Q: When a safety check makes the agent stop and ask for approval, do I get anything I can show the user as choices? I recall having nothing to display in that case. (Claude Agent SDK for TypeScript)**

You do from version 0.2.49 onward. That release of the Claude Agent SDK for TypeScript began populating permission suggestions when safety checks trigger an ask response, meaning the check calls for asking permission. The change was made so that SDK consumers can display permission options. If your app runs a release older than 0.2.49, upgrade to receive the populated suggestions, and then present them to the user when a safety check leads to an ask response.